**I heard Zencoder cut its AI code churn by ten times after moving to Claude. Is that the right number?**

No, the figure is smaller. Anthropic's customer case study on Zencoder, a provider of AI agents for software engineering, reports a 2x reduction in AI code churn with Claude. The baseline for that comparison is Zencoder's previous best solution. The case study ties the reduction to accuracy: with Claude, the agents produced more accurate code, and that code required less rework afterward.